A startup engineer on a Mac wants her Claude API calls traced in Datadog, and she also needs the `ant` tool installed. An older walkthrough she saved leaves out a header and includes an `xattr` command, and she isn't sure which parts still apply.

She can run the `/claude-api` skill in Claude Code 2.1.314 or later and let it guide the setup. The October 30, 2026 release updated that skill in two places. Its Datadog setup for API tracing began sending this header, as the Console does:

```
dd-llmobs-enabled: true
```

Its `ant` install instructions also dropped the macOS `xattr` step, which was outdated. If she configured tracing with an earlier version of the skill, she can compare her setup against the header above. She checks her version with `claude --version` before asking the skill for either task.